**Q: How does the detection script's result turn into Claude's permissions for that run?**

In the example from Claude Academy's AI-native SDLC playbook, a scheduled job runs the detection script each hour. The script prints JSON naming the tier that was breached:

```json
{"tier": "3sigma", "rule": "reading above 3 sigma", "reading": 1.9, "mean": 0.2, "sigma": 0.02}
```

The job looks up that tier in bands.yaml, the version-controlled response config, and starts Claude with that tier's tools or routes. Here `3sigma` maps to:

```yaml
  3sigma: { action: propose,
            routes: [pull_request, runbook:rollback-deploy] }
```

For this propose tier, Claude gets an allowlist holding `gh pr create` and the one command that triggers the pre-approved runbook.